**Q: Am I right that the reconciliation step in TRES Finance onboarding is nearly a formality when the books already match the chain?**

Yes. In the `tres-onboarding` skill of the TRES Finance plugin for Claude Code, Step 4 (Reconciliation) completes quickly when there are no gaps. The step works by invoking the `tres-recon-gaps` skill, which fetches reconciliation gap data and displays it. A gap here is a discrepancy between an on-chain balance and the book balance. When such discrepancies exist, `tres-recon-gaps` helps you resolve them. When none turn up, the onboarding instructions tell Claude to "celebrate and move on", and the flow continues to Step 5, where cost basis calculation is set up.